The Anthropic and Andela webinar "Connectors: put Claude to work in the tools you use every day" addresses a specific audience: people who copy and paste material into Claude to give it context. Connectors link Claude to tools such as email, calendar, files and chat. The session, scheduled for December 18, 2026, was set to show two things these connectors do: they bring that context into Claude, and they let Claude take action.